Some agent setups cannot drop the remaining-token figure from the model's view, even though avoiding it is the first choice for Claude Fable 5. Seeing such a countdown is what most often leads that model, occasionally and in very long sessions, to wind down or suggest a handoff. For this situation, telling the model plainly that limits are no reason to quit helps, and the suggested reassurance is worded as follows:

```text
You have ample context remaining. Do not stop, summarize, or suggest a new session on account of context limits. Continue the work.
```